`mcpServers`, under `networkPolicy.egress`, is where a forward proxy gets allowed on a Claude Enterprise MCP tunnel stack that is already running with the Helm chart's egress policy. Add an entry with the proxy's `cidr` and `port`, alongside the entries for your own MCP servers:

```yaml
- {cidr: 10.20.0.15/32, port: 3128}
```

The `anthropic` key stays as it is until a second egress policy change, since a new value there can cut the old pods' connections.